The platform lead at a mobile game studio sees his developers use an AI assistant only while writing code, one task at a time. He wonders whether it could run work side by side, help at other stages of a release, and whether his team is missing newer capabilities.

Anthropic's Claude Code webinar series addresses each question. It teaches how to parallelize Claude, which Anthropic says brings major productivity gains. It teaches how to embed Claude Code across the software development lifecycle (SDLC), from feature research at one end to CI/CD at the other. And it teaches how to use the latest shipped features the same way the Claude Code team uses them. His next step is to register for the series, "From manual coding to multi-agent orchestration," and follow those topics.